**A skill's slash name after plain text**

`/deploy` written mid-message in Claude Code, as in `go ahead and /deploy to staging`, runs nothing directly. When a skill's slash name follows plain text as a separate word with no punctuation attached, it counts as the user's permission for that message. Claude can then run the skill while it responds, and it judges from the wording whether the user asked for a run. Leaving off the slash lets a user write about the skill without permitting one.